Getting from product requirements and designs to working software more quickly is the purpose of a platform that T-Mobile developed in-house. Anthropic's article of December 17, 2026 described Claude's jobs there: helping produce code that meets T-Mobile's standards, adding unit tests that confirm each piece works as intended, and reviewing new code during writing so that problems are caught before reaching customers. T-Mobile calls this AI development platform NexCode.